**Checking an old model choice before a quiet handover**

Ngozi has inherited an internal summarizing tool from a colleague who moved teams. It is written in TypeScript, uses the Anthropic Foundry SDK, and has called Claude Opus 4.1 since the day it was built. She wants to know whether that model choice is still one to build on before she extends the tool.

The SDK's release history answers part of the question. Version 0.3.0 of the Anthropic TypeScript Foundry SDK, released on 2026-06-05, marked Claude Opus 4.1 as deprecated. The mark applies to that specific model, Claude Opus 4.1, and arrived in the same release that added middleware support to the client.

If her installed SDK is 0.2.0, from 2025-11-18, it predates the deprecation mark, so its silence tells her nothing. Ngozi records the deprecation in her handover notes and schedules a review of the model choice.